Priya runs platform engineering at a logistics company where three teams build on the Claude API in separate workspaces. Every month she guesses each team's share of the bill. The Get Cost By Dimension endpoint of the Claude API can split it for her, because `workspace_id` is a `group_by[]` dimension. So is `user_profile_id`, for cost per user profile.

```http
GET /v1/organizations/analytics/cost?starting_at=2026-09-01T00:00:00Z&ending_at=2026-10-01T00:00:00Z&group_by[]=workspace_id
anthropic-beta: analytics-usage-cost-2026-08-24
```

To narrow the report, she can add `workspace_ids[]` with tagged workspace IDs (`wrkspc_...`) or `user_profile_ids[]` with tagged user profile IDs (`uprof_...`). Each filter takes up to 100 items. The endpoint is in beta, so the header above is mandatory. It needs an API key with the `read:analytics` scope or an Admin API key, and organizations with HIPAA readiness enabled receive a 400 error.